# Troubleshooting: an approved Anthropic program isn't applying in your Google Cloud project

**Symptom:** Your organization is approved for the Cyber Verification Program, one of Anthropic's programs that give approved organizations more access, but Claude calls from a Google Cloud project don't get that access.

**Check whether the project is linked.** Anthropic can't tell that a cloud environment is yours until you prove that you administer it. The Verification Portal, where organizations request Anthropic's programs, accepts three kinds of linked cloud account: an AWS account, a Google Cloud project, or an Azure subscription. Each kind covers its own set of platforms, so a linked AWS account does nothing for a Google Cloud project. To link the project, identify it, grant verification access, and verify. Contact your Anthropic account team first if the project already has zero data retention (ZDR) or a data retention exemption, or if you offer end customers ZDR.

**Check the platform.** A project link covers Claude Models on Google Cloud (Anthropic managed) and Claude Models on Google Cloud (Google managed). It can't make a program work on a platform that doesn't offer it, and the Claude Help Center lists the platforms that offer the Cyber Verification Program.

**Check the order of setup.** If you set up the Anthropic managed platform after linking, open the project on the **Linked accounts** page and click **Refresh**. This verifies the project again and links its new Claude Platform organization to yours. You can't undo that link yourself, so check for reasons to wait first. The button appears only when the link was made with the standard "Link a cloud account" steps.

**Check the access levels.** Turn them on for the project under **Access on linked accounts** on the program's page. The portal can ask for billing details, and a change can take some time to arrive.